A single question about a chart can take several rounds before Claude answers. The question and the image arrive together in one user message, and the model, claude-fable-5 in this Python example, views the image as patches of 28 by 28 pixels. Each time something is too small to read, it requests a region and receives that region magnified, and it can ask again as often as needed. The Claude Cookbook calls this cycle the zoom-tool loop.